Two teams at a game studio share one settings module. The dialogue team lists its backup model by name, the quest team writes `fallbacks: "default"`, and they want a single beta string that suits both.

The setting in question is the Claude API's beta `fallbacks` parameter, which re-runs a policy-declined request on another model in the same call. It has an array form and a scalar form, and the beta values differ in reach. `server-side-fallback-2026-07-01` is accepted for both forms. `server-side-fallback-2026-06-01` works for the array form only, so it would not serve the quest team. Any other `server-side-fallback-*` value returns a 400.

The July value is therefore the one to share in their TypeScript `client.beta.messages.create` calls:

```typescript
// dialogue team (array form)
betas: ["server-side-fallback-2026-07-01"],
fallbacks: [{ model: "claude-opus-4-8" }],

// quest team (scalar form)
betas: ["server-side-fallback-2026-07-01"],
fallbacks: "default",
```